**Q: First week at the clinic, and nobody has written a supervisor guide for our area yet. What happens if I run `/legal-clinic:client-intake` anyway?**

You get the generic intake. The client-intake skill in Anthropic's legal-clinic plugin (anthropics/claude-for-legal) tells Claude to look for a practice-area guide, a file with the supervisor's intake questions, red flags and good-fit criteria, and to use the generic intake when there isn't one.

Claude is also instructed to disclose this at the end of the intake summary with the note: "This was a generic intake — your supervisor can tailor the questions for your clinic type with `/legal-clinic:build-guide`." That command is the one your supervisor would run to tailor the questions.